**Free, with no chat box, and still Customer use**

A small studio publishes a free recipe app. Claude writes the ingredient substitution tips in the background, and people using the app never type anything to the model. The developer is linking the app's AWS account in Anthropic's Verification Portal, which asks what the account is used for. Since nobody pays and nobody prompts, she leans toward **Internal use**.

The correct answer is **Customer use**. The portal defines it as a product or service that people outside your business use, even if it's free or your end users can't prompt the model. Home cooks are outside the studio, so neither the price nor the missing text box changes the answer.

The question can appear for an AWS account or a Google Cloud project. Changing the answer afterward requires Anthropic support, so she selects **Customer use** the first time.